A custom role with the **Claude Tag Admin** permission (Enterprise plan, set up by an Owner) is created at **Organization settings > Roles**. Select **Add role** and name it. On the **Admin permissions** tab, set **Claude Tag Admin**, under **Product controls**, to **Can manage**. If the member is an Admin today, also set **User Management** to **Can manage** and **Analytics** to **Can view** under **Admin controls**, because the **Custom** role type removes them from the built-in Admin role. Don't change the **Capabilities** or **Connectors** tabs. Select **Save**.